**Can I hide the 1M context models in Claude Code so I stop selecting them by accident?**

Yes. Set this environment variable:

```text
CLAUDE_CODE_DISABLE_1M_CONTEXT=1
```

With `CLAUDE_CODE_DISABLE_1M_CONTEXT` set to `1`, Claude Code removes the 1M variants from the model picker entirely. Those variants carry the `[1m]` suffix and use the 1M-token extended context window. The setting is useful if your plan includes 1M context only through usage credits, because selecting a `[1m]` model without credits turned on produces the error `Usage credits required for 1M context`. If you've already selected such a model, running `/model` and choosing one without the suffix clears that error.